**`BetaWorkspaceChangedConcurrentlyErrorDetails`**

`BetaWorkspaceChangedConcurrentlyErrorDetails` is an error details object in the Claude platform's beta Workspaces API. Its `error_code` is `"workspace_changed_concurrently"`, and its `field` names the request field whose change was refused. The one documented value of `field` is `"inference_data_privacy.human_review"`, but other values may be returned. The value is a name with no data of its own.

```
error_code: "workspace_changed_concurrently"
field: BetaWorkspaceChangedConcurrentlyField

BetaWorkspaceChangedConcurrentlyField = "inference_data_privacy.human_review"
```